Nadia, a QA lead for an online cooking school, asks the developers for a clear error whenever someone types while messaging is off or attaches an oversized recipe video.

The example `ChatManager` class in the Zoom plugin for Claude's Video SDK for Web chat guide checks these cases before sending. Its `sendMessage(text, receiverId = null)` reads the current privilege first:

```javascript
if (privilege === ChatPrivilege.NoOne) {
  throw new Error('Chat is disabled');
}
```

Otherwise it calls `send` when a receiver ID is given and `sendToAll` when there is none. Its `sendFile(file, receiverId)` makes two checks:

```javascript
if (!this.chatClient.isFileTransferEnabled()) {
  throw new Error('File transfer is disabled');
}

const settings = this.chatClient.getFileTransferSetting();
if (file.size > settings.maxFileSize) {
  throw new Error(`File too large. Max: ${settings.maxFileSize} bytes`);
}
```

An upload is refused when file transfer is off or when `file.size` exceeds `maxFileSize`, which the error reports in bytes.